Before booking a week at the coast, a dental hygienist wants to know how many days off he has left. He is also puzzled that his last paycheck was smaller than he expected. His practice runs its HR on isolved.

Both questions fall within what the isolved People Cloud connector for Claude offers employees. With it, he can check his time off balances and submit a time off request for the trip. For the paycheck, he can view his pay history with full earnings and deduction detail, which shows what he earned and what was taken out. He can also see his withholding in plain language.

One condition applies to all of this: the connector's capabilities vary based on the organization's isolved configuration and enabled services, so what he finds available depends on how his practice has set up isolved.